`~/.claude/remote/srv/` and `~/.claude/remote/ccd-cli/` are the two folders on an SSH host where Claude Desktop puts its own copies of the programs for SSH remote sessions. Those programs are the remote server and Claude Code. Both folders are in the SSH user's home directory. Claude Desktop places copies there before an administrator turns on `sshHostProgramsPreinstalled`, the device-managed key that makes it use programs preinstalled on the host in `/usr/libexec/claude-desktop-ssh`.